**Apply, View, Finish setup: what do these buttons mean for EFS in the Verification Portal?**

They show where your company stands, since only eligible organizations can get Enterprise Frontier Safeguards (EFS), a beta feature on Claude Platform on AWS.

- **Apply** on the **Enterprise Frontier Safeguards** card means that you still need to apply.
- **View** on the card means that your company has already applied.
- **Finish setup** on the application's page takes you to the terms. If the page doesn't show it, wait for Anthropic's decision.

When you can't open the portal, or none of these cases explains your lack of access, ask your Anthropic account team or contact Anthropic support.